Late in a prototype sprint, a developer building a weather-briefing agent for a sailing club on Claude Managed Agents wants a quick way to authenticate to a forecast service. He adds a line to the agent's instructions: "Use this key for the forecast API," followed by the key. A teammate suggests pasting it into the first chat message.

Both shortcuts should be avoided. API keys placed in the system prompt or in user messages persist in the session's event history.

Two supported routes exist. A vault, Anthropic's credential store, can hold the key as an `environment_variable` credential: the sandbox sees a placeholder, and the real key is substituted into headers or the body as requests leave for allowed hosts. Where that doesn't fit, as in self-hosted sandboxes, which don't yet support the type, he registers a custom tool and lets his own application make the authenticated call.